Before committing to a design, the engineer behind a warehouse inventory assistant wants to know whether push notifications about agent jobs are available on her platform, how mature they are, and what stays stored after a job ends.

The feature is webhooks in Claude Managed Agents, which notify a server of major state changes. They are in beta, and the beta header is `managed-agents-2026-04-01`. Two platforms support them, both at beta status: the Claude API and Claude Platform on AWS.

On retention, Managed Agents webhooks are not eligible for ZDR. The one exception is self-hosted Managed Agents under Legacy ZDR. Sessions are stateful resources, and their transcripts persist until you delete them. If she wants old inventory transcripts gone, her application has to delete them.